"Fast Routing Questions (Ask First)" is the opening checklist of the Meeting SDK forum-questions reference in the Zoom plugin, a partner-built Claude plugin in Anthropic's knowledge-work-plugins repository. It lists five things to ask about a Zoom Meeting SDK problem. These are the platform (Web, Android/iOS, Windows/macOS or Linux headless), the web integration (Client View or Component View), the join type (join as participant or start as host), the auth inputs the developer has, and the exact error code or message together with the SDK version.